**Q: Our network team listed the HTTP forward proxy under `networkPolicy.egress.mcpServers` last week, and the Claude Enterprise MCP tunnel (Helm) is happy. Is the egress policy finished?**

Not yet. On a running Helm stack where the forward proxy was added under `mcpServers`, the chart's egress policy needs a second change, and that change takes away the pods' direct route to Anthropic.

Timing matters. A tunnel client that lacks the forward proxy's address still connects straight to Anthropic, so it looks healthy until that route closes and then loses its connection. Run the tunnel client's `doctor` command on every gateway pod first. Each pod must show, for both `relay.anthropic.com` hostnames, a `path` line naming the forward proxy and an `auth` line starting with `OK`. Make the second change only after all pods pass.